A data engineer's import job crashes on a record saying that a code-scanning project was created. His parser assumes that every project change names the permission behind it, and this record names none.

The record is valid. In the Compliance API feed at `GET /v1/compliance/activities`, the `claude_code_security_scan_project_updated` activity reports state changes to a Claude Code Security scan project. Its `access_via` field, which says how the actor was authorized (as `"owner"` or `"member"`, for example), is an optional value that may be null. It is absent when no project relationship was involved, as with the project's creation or an automated change. Events recorded before the field was introduced omit it too.

His parser should therefore accept records without `access_via`. A missing value on an older event doesn't show that the change was automated, since the event may simply predate the field.